A text adventure game tells Claude to halt at either of two marker words, one for the end of a scene and one for the end of the game. The developer needs to know which marker halted the output so the game can show the right screen.

In the Claude Messages API, custom markers go in the request's `stop_sequences` parameter. When Claude emits one of them, the response's `stop_reason`, the field that explains why generation stopped, is `"stop_sequence"`. A separate response field, also named `stop_sequence`, shows which marker fired. In Python:

```python
client = anthropic.Anthropic()
response = client.messages.create(
    model="claude-opus-5-6",
    max_tokens=1024,
    stop_sequences=["END", "STOP"],
    messages=[{"role": "user", "content": "Narrate the scene, then say END"}],
)

if response.stop_reason == "stop_sequence":
    print(response.stop_sequence)
```

The request parameter is plural, `stop_sequences`, and the response field is singular, `stop_sequence`.